For a product deployed on several clouds, a model that keeps automatic conversation summaries everywhere avoids per-platform choices. Claude Haiku 5.5, Sonnet 5, Sonnet 5.5, Opus 4.8, Opus 5 and Opus 5.5 appear on five platform lists, as do Opus 4.7, Fable 5 and Fable 5.1. Those five are Claude Models on Google Cloud (Anthropic managed), Claude Platform on AWS, both Bedrock listings (Amazon Bedrock and its bedrock-runtime variant), and the Claude API. On each, the feature is threshold compaction through the Messages API, in beta.